**Q: The place where I want to host my html-plan page wraps the content in its own `<html>` and `<body>` tags. Can the packer give me a version without them?**

It can. Add the `--artifact` flag when you run `pack.mjs`, the packer in the html-plan plugin from the anthropics/claude-plugins-community repository:

```
node runtime/pack.mjs plan.html --artifact
```

With that flag, pack also writes `plan.artifact.html`, which is the page without its own `<html>` and `<body>`, intended for a host that adds them. The artifact file is an extra output: you still get the normal `plan.packed.html`, with the runtime and local images inlined, alongside it.